`platform_user_profile_deleted` is the activity type that the Compliance API endpoint `GET /v1/compliance/activities` uses for the deletion of a user profile. Its `user_profile_id` string contains the tagged ID of the profile that was deleted. The record also has an `actor`, and it can include `id`, `created_at`, `organization_id` and `organization_uuid`, all four of which are optional.